A Rust program collects readings from greenhouse sensors, and its author wants Claude to write a short daily report for growers. The farm's accounts and permissions already sit in a Google Cloud project, so the calls should use Google credentials.

Claude Models on Google Cloud (Anthropic managed), the Anthropic-operated Claude API reached through a Google Cloud project, is supported by the `anthropic` crate with the `google-cloud` feature turned on:

```bash
cargo add anthropic --features google-cloud
```

```rust
let client = anthropic::platforms::google_cloud::Client::from_env()?;
```

The feature name uses a hyphen, while the module path uses an underscore (`google_cloud`). Settings come from environment variables such as `ANTHROPIC_GOOGLE_CLOUD_PROJECT` and `ANTHROPIC_GOOGLE_CLOUD_WORKSPACE_ID`. To set them in code, the author calls `.project()` and `.workspace_id()` on `google_cloud::ClientBuilder::from_env()`. The client is in beta, and the latest release should be used.